Administrator access in a Cognito Forms organization is what a user needs before setting up the link between that organization's forms and Claude. Plan level matters too, since availability is stated for Pro, Team, and Enterprise plans. Both points come from the Claude marketplace listing for the Cognito Forms connector, the plugin for creating forms, analyzing submissions and downloading files.